Elena, a frontend developer, spends the whole day inside VS Code. Her team's links to Claude Code keep opening a separate terminal window, and she would prefer the session to appear next to her files in the editor.

Those links use `claude-cli://`, Claude Code's deep link scheme, which opens Claude Code in a new terminal window. The Claude Code VS Code extension registers a handler of its own at a different URL:

```text
vscode://anthropic.claude-code/open
```

A link to that address opens a Claude Code editor tab rather than a terminal window. Elena can ask her team to offer both forms: `claude-cli://open` for people who work in a terminal, and `vscode://anthropic.claude-code/open` for people who use the VS Code extension and want a tab in the editor.